The Spend Limits API for Claude Enterprise organizations can write only one kind of limit: the per-user override, a spend limit for an individual member. It cannot set a seat-tier default, a group default, or an organization-level default. Those defaults, which members inherit when they have no override, are configured in claude.ai Organization settings instead of through an API call.